The detailed check reference in the nda-review skill of Anthropic's commercial-legal plugin lists the categories to check in an NDA, such as mutuality, the definition of Confidential Information and carveouts. It does not hardcode thresholds. Whether a given check lands in GREEN (route to signature), YELLOW (needs a lawyer's eyes on specific items) or RED (stop, talk to legal first) is determined by the team's positions in `~/.claude/plugins/config/claude-for-legal/commercial-legal/CLAUDE.md`.